Among Claude Fable 5.2, Claude Opus 5.6, Claude Sonnet 5.6 and Claude Haiku 5.5, the lowest starting price is $0.10 input / $0.50 output per million tokens, and it belongs to Claude Haiku 5.5. That model matches the others with 1M tokens of context and 128K of synchronous output. Thinking on Claude Haiku 5.5 is adaptive, its Claude API effort default is `medium`, and its knowledge is most reliable through June 2026.